**Question: My PR is still a draft, so I figured Claude can't look at it until I mark it ready. Any way around that?**

It can look at it now. Automatic reviews in Claude Code Review skip drafts and pull requests from forks, but a requested review works on both. Post this comment on the pull request:

```
@claude review
```

You need write access to the repository for the request to work. Reviews that developers request are billed to your organization, so each one adds to what it spends on Code Review.